Browser use tool calls that arrive together in one Claude turn follow a fixed rule: once one of them fails, the remaining calls of that turn must not be executed. The rule binds developers who write their own loop around a driver, which is a subclass of the beta browser toolset class in the Anthropic Python or TypeScript SDK. Such a loop runs the calls in order and stops running them at the first error result. It still returns a `tool_result` block for each call that it skipped, so no call in the turn is left without an answer.